**Translating Claude's thinking for our Spanish UI**

*Our Python agent (`claude-opus-5-6`, adaptive thinking, tools) shows its reasoning to Spanish-speaking staff. Can I swap the translated text into the thinking blocks so that the history matches the screen?*

Keep the translation out of the history. When a tool loop edits or rebuilds Claude's thinking blocks, the Claude API rejects the request with a 400 error, and replacing the text is an edit. Show your translated copy on screen, and send the original blocks back unchanged.

Anthropic's inventory agent tutorial does this by using `response.content` itself as the assistant message, appended before the tool results:

```python
messages.append({"role": "assistant", "content": response.content})
# run the tool calls and build `results`, then:
messages.append({"role": "user", "content": results})
```

Nothing is copied field by field, so the thinking blocks return exactly as they arrived.